Yuki runs support operations and wants Claude to use a new API key in `#support`, replacing the one it has there. A colleague holds the key, so she sent him a link to enter it himself. He submitted it and she approved it, yet Claude still uses the old key in the channel.

Claude Tag, which lets Claude work in team tools from Slack, calls this a setup link; it works for Bearer and Basic credential types. When the link comes from a workspace's or channel's connect form, and it is for a custom connector or for a credential that replaces one, the place doesn't switch on its own. Once the link is used, Yuki opens the connector's page from the **Claude's connectors** tab in **Organization settings > Claude Tag** and picks the new credential for `#support` under **Assign access**.